Noor is debugging a folder viewer that talks to a Model Context Protocol (MCP) server. Nested files never appear, long folders seem cut short, and she cannot tell subfolders from documents.

All three symptoms follow from how `resources/directory/read` works in the MCP Skills extension (`io.modelcontextprotocol/skills`). This optional method, callable only when the server declares `directoryRead: true`, returns direct children and nothing deeper. To go down a level, the client sends another request for the child directory.

A child directory is recognizable by `mimeType: "inode/directory"`. Directory URIs carry no trailing slash, so the correct form is `skill://code-review/references`. Results are paginated with `cursor` and `nextCursor`: when a response includes `nextCursor`, Noor's viewer passes that value as `cursor` in the following request to get the remaining children.